Before a team on Amazon Bedrock's `bedrock-mantle` endpoint swaps in a 5.5-version Sonnet or Haiku model, it has an access check to make in the AWS console, under Amazon Bedrock model access. The check concerns Claude Haiku 5.5, ID `anthropic.claude-haiku-5-5`, and Claude Sonnet 5.5, ID `anthropic.claude-sonnet-5-5`. The endpoint serves both. If the team needs models open to every Amazon Bedrock customer, the choices in these families are Claude Haiku 4.5 at `anthropic.claude-haiku-4-5` and Claude Sonnet 5 at `anthropic.claude-sonnet-5`.